**Q: When the QuickDesign UGC video pipeline edits an avatar photo with nano-banana-2, does it matter how the prompt opens?**

It does. The UGC (user-generated content) video pipeline, part of the quickdesign plugin in anthropics/claude-plugins-community, tells Claude to write nano-banana-2 prompts for reference-image edits with edit-style verbs. The prompt should begin like `Edit @Image1: ...`, where `@Image1` labels the reference image, and should avoid compose-style wording such as `Compose a vertical 9:16 frame...`.

According to the pipeline, the compose form makes nano-banana-2 regenerate a fresh image with an AI look. The avatar's lighting, its grain and its lo-fi authenticity are lost in that regeneration, and an edit-style opening is how the pipeline avoids it.